Claude Code places a block cap on `Stop` hooks. A hook is a user-defined shell command that Claude Code runs at a specific point in its lifecycle, and a `Stop` hook can block Claude from stopping so that it keeps working. Once such a hook has blocked eight times in a row, with no tool call from Claude between the blocks, Claude Code overrides it. The turn then ends with a warning that the `Stop` hook blocked too many consecutive times.